When a user disconnects a managed MCP server or switches it off, Claude Desktop doesn't sign that user in to it automatically. An automatic sign-in is also dropped when the account's user name or email address doesn't match the person signed in to Claude Desktop. Both rules cover `oauth.autoConnect` (**Auto-connect**) and `oauth.enterpriseManaged` (**Auto-connect with your identity provider**) in version 20.10192.0 or later. The name comparison is omitted only by **Auto-connect**, when the user is unknown to Claude Desktop, such as with a credential helper or AWS sign-in for the model provider.